A research associate at a small brokerage has been asked to help produce the firm's first full report on a company it has never covered. She has the analysis, but she has no outline for how the finished document should be organized.

Anthropic's GitHub repository anthropics/financial-services has a file for this purpose. Inside the equity-research vertical plugin, the initiating-coverage skill includes `assets/report-template.md`, titled "Equity Research Initiation Report Template". It provides the structure for creating a comprehensive equity research initiation report and is meant as a guide when the final report document is constructed. The full path is:

```
plugins/vertical-plugins/equity-research/skills/initiating-coverage/assets/report-template.md
```

The repository's README adds a condition. Its agents draft analyst work product, such as research notes, for review by a qualified professional, and nothing in the repository constitutes investment advice.